A QA engineer's single-shot test agent, written with the TypeScript Claude Agent SDK, died when the Claude Code process crashed before any result message arrived. He still has the assistant messages and wants whatever numbers they can give.

He sums their `usage`, counting each API response once by its `id`. In single-shot mode every assistant message counts; in streaming input mode only those after the last result do.

```typescript
import { query } from "@anthropic-ai/claude-agent-sdk";

const seenIds = new Set<string>();
let inputTokens = 0;
try {
  for await (const message of query({ prompt: "Summarize this project" })) {
    if (message.type === "assistant" && !message.parent_tool_use_id) {
      if (!seenIds.has(message.message.id)) {
        seenIds.add(message.message.id);
        inputTokens += message.message.usage.input_tokens;
      }
    }
  }
} catch (error) {
  console.error(`Session ended with an error: ${error}`);
}
```

Cache tokens can be added the same way. This yields main-loop input and cache tokens only. Subagent usage is lost, and so are output tokens and USD cost, since per-step `output_tokens` is a placeholder.